The `Anthropic.Bedrock` namespace of the Anthropic C# SDK contains `AnthropicBedrockClient`, whose constructor can take an `AnthropicBedrockApiTokenCredentials` object. That object's `BearerToken` property holds a token used instead of AWS credentials, and `Region` selects the AWS region for Claude requests on Amazon Bedrock's `bedrock-runtime` endpoint.

```csharp
using Anthropic.Bedrock;

var client = new AnthropicBedrockClient(
    new AnthropicBedrockApiTokenCredentials
    {
        BearerToken = "your-bearer-token",
        Region = "us-west-2",
    }
);
```

When the client targets a Claude model numbered 4.6 or lower, pin the last major SDK version before API version `2026-10-21`, because requests that send that version to those models on Bedrock can return a 400 error.